Overnight, Tomás leaves a `claude -p` refactoring job running. Notes that his other Claude Code sessions send it wait for approval and are gone after five minutes, long before he wakes up.

Cross-session messaging in Claude Code (v2.1.224 or later on macOS and Linux, v2.1.234 or later on native Windows) keeps a message held by the inbound default, which applies when no `crossSessionInbound` value is in effect, only until the `dialogExpiry` deadline. To keep such messages until the session ends, Tomás sets:

```json
{
  "dialogExpiry": "never"
}
```

A different rule covers messages held because `crossSessionInbound` is explicitly set to `hold`. Those messages don't expire at all, and Claude Code delivers them when an `accept` value later applies. `dialogExpiry` matters only for messages held by the default.